A finance associate scripts a quick call to `claude-sonnet-5-5` through the Anthropic Python SDK to condense a loan agreement. The bullets read well, and she wonders whether the job is finished. Her prompt is the basic one from the Claude Cookbook guide "Summarization with Claude":

```python
prompt = f"""Summarize the following text in bullet points. Focus on the main ideas and key details:
{text}
Wrap your entire summary in <summary></summary> tags.
"""
```

According to that guide, such a prompt yields a simple summary but may not capture all the nuances needed for legal or financial documents, and a loan agreement is that kind of document. The guide presents the basic prompt as a first attempt to improve upon. Its next step is multi-shot summarization, which appends 3 examples of summarized documents to the prompt and adds the instruction "do not preamble", aiming at better and more structured output.